P2 (High), in the priority framework of the ticket-triage skill in Anthropic's customer-support plugin, applies when a major feature is broken, a significant workflow is blocked, many users are affected and there is no workaround. The indicators are a broken core workflow with the product still partially usable, multiple users or a key account impacted, time-sensitive work blocked, and no reasonable workaround. Under its SLA (service-level agreement) expectation, support responds within 4 hours, investigates actively the same day, and sends updates every 4 hours.